Copywriters using an agency's in-house agent complain that their history list is a wall of first prompts, such as "Write a haiku about merge conflicts." They want to label chats themselves. Diego, the developer, was about to keep a separate spreadsheet of names.

The Claude Agent SDK for Python offers `rename_session()` from `claude-agent-sdk` v0.1.51. It appends a title entry to the session's transcript. The next call to `list_sessions()` reports that title as `custom_title`, and the session's `summary` shows the custom title as well.

```python
from claude_agent_sdk import list_sessions, rename_session

DEMO_DIR = "/path/to/project"
sid = list_sessions(directory=DEMO_DIR)[0].session_id  # newest session
rename_session(sid, "Haiku corner", directory=DEMO_DIR)

for s in list_sessions(directory=DEMO_DIR):
    print(s.custom_title or "(auto)", "|", s.summary[:40])
```

The renamed row prints `Haiku corner | Haiku corner`. Sessions that were never renamed have an empty `custom_title` and fall back to "(auto)".